**Turning "a week from Thursday" into a reminder with Claude**

Suppose someone tells an assistant built on the Claude API, "Set a reminder for my doctor's appointment. It's a week from Thursday." The desired answer is "OK, I will remind you." The request sounds simple, but making Claude schedule something for a future date takes custom tools, meaning developer-built capabilities that Claude can call. A developer who wants to practice building this behavior can find it as the hands-on tool use project in "Building with the Claude API," a Claude Academy course.